A supervising professor named Helen Marsh suspects that two of her students take client calls on the walk to class and never write them down. She asks whether the clinic's software can catch the omissions for her.

It cannot see a call that nobody entered. The `/client-comms-log` skill, which keeps per-case contact logs in the legal-clinic plugin of Anthropic's claude-for-legal GitHub repository, does not enforce log discipline. If a student fails to log a call, the skill has no way to know. Its documentation calls log hygiene "a clinic-culture problem" and says the skill just makes logging easy: the student writes a two-sentence entry after each contact, and the skill formats and appends it.

Marsh can run `--patterns`, a supervision mode that scans existing entries for concerns such as long stretches with no contact on an active case. Setting the logging habit itself falls to the clinic.